**What to do before writing a custom skill for Claude**

Understanding how skills behave should come ahead of building one's own. A new user gets there by trying the skills Anthropic has already built, for example by asking Claude to "Create a PowerPoint presentation about Q3 results," which uses the PowerPoint skill automatically when Code execution and file creation is on. Custom skills follow once the mechanics are familiar. Anthropic lists this among its best practices for skills under the name "Start simple."